**Two ways to stream while Claude calls tools: which one is the default choice?**

*Starting a fresh Python project on the Claude API. I want output on screen as it arrives, and Claude will use tools. What are my options?*

There are two. The first is the tool runner, the beta SDK helper that executes your tool functions for you. It streams when you call `client.beta.messages.tool_runner(..., stream=True)`. The second is a manual loop, in which your own code opens `client.messages.stream(...)` for each turn and runs the tools itself.

Reach for the manual loop only when two conditions both hold: you are not using the tool runner, and you need per-token streaming with tools. If the tool runner suits your project, streaming alone is no reason to leave it.